# Beta, experimental, breaking, deprecated: four labels in Claude Desktop v18.57950.1

Four third-party (3P) changes in Claude Desktop v18.57950.1 (2026-12-08) carried a status label, and each called for a different response from administrators.

**Beta: `usageTags`.** This key added tags, for example client, that people fill in on Cowork projects. Each project's tags travel with its usage to the organization's telemetry collector, which lets an administrator see what a project costs.

**Experimental: Code Mode.** It was opt-in through `settings.json` and limited to Bedrock, Vertex AI or Foundry, in local Code sessions and on Linux and Mac SSH hosts. An install configured by a device profile or a server was left out in this version. For other installs, listing `REPL` in `disabledBuiltinTools` keeps Code Mode off.

**Breaking: Auto mode in Code.** The change applied where Anthropic has ended its built-in check. There, Code asks for approval of risky actions or refuses them if the provider's check can't get through the organization's gateway, or if `inferenceGatewayAutoModeServerChecks` is `false`. The remedy is to let the check through and afterward remove the `false`.

**Deprecated: three keys.** `coworkTabEnabled`, `chatTabEnabled` and `chatAdvancedFileAnalysisEnabled` received an end date: the app would stop reading them at 12:00 PM PT on December 17, 2026. For a deployment that used them to keep both Chat and Cowork off, both would turn on at that moment. Removing the settings earlier had the same result. The exception was a deployment with `desktopHome` set to `off`.